A solo developer of an invoice-reading tool has written code meant to charge Claude usage to each customer's own Claude organization. The worry is simple: before any real customer is involved, how can she see that the charge lands on their side and not on hers?

Linked billing, in beta on the Claude API, is tried first on a test customer. This is a second Claude organization that she owns herself. Because both organizations are hers, she can check which one pays for a request. The test customer has one payment condition: it must pay Anthropic directly, either through invoiced billing or through credit that can pay for these requests. She makes sure the second organization meets that condition, links it to her OAuth app through the normal approval, and then sends a billed request and looks at which organization paid.